Seeing several different valid tokens from one Claude Code session is normal in a self-hosted environment (public beta, Team and Enterprise plans). Each token in `CLAUDE_CODE_SESSION_ACCESS_TOKEN` lasts four hours by default and never more than eight, so the runner obtains a fresh one ahead of expiry and pushes it into the session. Subprocesses that Claude launches after that point pick up the new value. Whichever token arrives, your service checks the `exp` claim and refuses the token if that time has already passed.